Developers who already describe data with Zod can reuse that style for Claude tools in TypeScript: one object holds the tool's name, its description, the schema and the async function to execute. The helper that takes this object is `betaZodTool`, a beta export of `@anthropic-ai/sdk/helpers/beta/zod`. Where the eager streaming flag goes depends on the SDK version. Release 0.136.0 and newer take it as an option, and older releases need it spread onto the returned tool.

```typescript
// Before @anthropic-ai/sdk 0.136.0
const getWeather = {
  ...betaZodTool({
    name: "get_weather",
    description: "Get current weather for a location",
    inputSchema: z.object({
      location: z.string().describe("City and state, e.g., San Francisco, CA"),
    }),
    run: async ({ location }) => `72°F and sunny in ${location}`,
  }),
  eager_input_streaming: true,
};
```